**My notes on the `ant` CLI say "`--max-items` to cap output, `--limit` for page size." Does that rule also cover listing invites and API keys for our org?**

Your notes describe most `ant` list commands correctly, but five Admin API lists are the exception. Under `ant beta:organization`, the CLI's namespace for managing an Anthropic organization, `--limit` itself caps the results of the lists for members, invites, workspaces, workspace members and API keys. Invites and API keys are therefore both affected.

The member list shows the pattern:

```
ant beta:organization:users list --limit 10
```

That command returns no more than ten members, however large the organization is. A small `--limit` added to one of these five lists as a paging hint would cut the output short.